**How the workshop sweep knows its way around tau2-bench**

Sweeping Sierra's tau2-bench tool-use benchmark over thinking and effort settings raises three practical questions. Where in the harness does the patch for thinking/effort go? Which airline-domain tasks should run? How are the results read? In Anthropic's "Picking the Right Model" workshop, a tau2-bench-specific companion file answers all three, and the task set it specifies is 20 stratified airline tasks. That file is read during Phase 2, the sweep phase, of the workshop's Claude Code skill `eval-audit-and-sweep`.